A worker is either an `ant beta:worker` command or an SDK worker. In self-hosted Claude Managed Agents, it polls the server, `cma-server`, for work and then runs the agent's shell and file tools inside your sandboxes, the isolated workspaces that you host. The division of labor is strict: `cma-server` serves the API and runs the agent loop, but it never executes an agent's shell or file tools.